For a heat map of who used Claude Enterprise on which day, a developer at an e-learning company loops over 14 dates and calls for costs once per date. A time bucket replaces the loop.

The cost endpoint of the Usage and Cost Analytics API splits a range into days when `time_bucket_width` is `1d`. In the Python SDK:

```python
import anthropic

client = anthropic.Anthropic()

cost_rows = client.beta.organization.analytics.cost.list(
    starting_at="2026-06-09T00:00:00Z",
    ending_at="2026-06-23T00:00:00Z",
    time_bucket_width="1d",
    actor_types=["user_actor"],
    group_by=["actor"],
    limit=1000,
)
```

Each member gets one row for each day with usage, so the heat map has to fill idle days itself. Go through every page to collect each member's full series. The Admin API key needs `read:analytics`. Cost for recent days can still change, and the last day might be partial.